On Tuesday morning a DevOps lead pushed his company's negotiated rates out to all Claude Code users. By lunch he wants proof that the change arrived, and comparing dollar amounts by hand seems a slow way to get it.

Claude Code gives a direct signal. The rates travel in the `modelPricing` managed setting, which requires v2.1.242 or later. To check it, he opens a session that has received the managed settings and runs this at the prompt:

```text
/usage
```

He then looks at the Session block. Once the setting has loaded, the `Estimated cost` line carries the note `at your organization's configured rates`. The session he tests in matters, since the confirmation applies to a session that has already received the managed settings. The dollar figure on that line is still an estimate.